**My random split for a Claude eval came out with train averaging far below test at baseline. Keep it? Harder train cases give the analyzer more to chew on, right?**

Keep it only if the two means agree within noise. Before a hillclimb (rounds of changes guided by the eval score), compare the train and test means at baseline. If the gap is larger than noise explains, re-draw the split before round 1, because train and test have to be the same population.

You don't need a harder train set to work on failures. With a randomly drawn split, the analyzer, which reads train results and proposes fixes, can still focus on the failing cases within train.